**Legacy ZDR rules for Covered Models**

Legacy zero data retention (Legacy ZDR) treats the Covered Models, the Claude models that normally require 30-day data retention, differently by model:

- Claude Fable 5.2, 5.1 and 5 and Claude Mythos 5.2, 5.1 and 5 are not available under Legacy ZDR unless Anthropic expressly authorizes their use.
- Claude Opus 5.6 is usable under Legacy ZDR only if the organization is eligible, and not every Legacy ZDR organization is.